The `quote-build` skill, part of Anthropic's Claude for Manufacturing plugin, treats the negotiation loop as core behaviour and not as a follow-up feature. The negotiation loop is the round of quote revisions that follows a customer's response to a quote. The skill's reference file `revisions.md` opens with the reason: "Most of an estimator's time goes into revisions, not first drafts."